Creating a federation rule for a SPIRE workload produces an identifier beginning with `fdrl_`, and the workload needs that value in its own environment to authenticate to the Claude API through Workload Identity Federation. It differs from the issuer's `fdis_...` ID and the service account's `svac_...` ID that appear inside the rule. The `fdrl_...` value belongs in `ANTHROPIC_FEDERATION_RULE_ID`.